Release notes and support serve different needs for anyone using Claude API betas. The Claude Platform release notes are the resource to follow for updates to beta features. These features are experimental: they may have breaking changes with notice, or be deprecated or removed. Support, reached at https://support.claude.com/, is the contact when help is needed with a production issue.